Imagine a script running in Claude's sandbox that has to invoke a lookup tool defined in the same Claude API request. Calling a request's tools from sandboxed code is what programmatic tool calling does, and the Models API shows whether a given model allows it. The value to consult is `capabilities.code_execution`, at the top level of the capabilities. Despite its name, this value doesn't say whether the model accepts the code execution tool itself.